**Changing an employee's hours in Gusto without overwriting them wrongly**

To take an employee from 40 hours to 45 in a Gusto payroll, the number sent must be the new total, because whatever is sent overwrites the stored figure. Anthropic's small-business plugin handles this by having Claude read the payroll with `get_payroll` every time, work out the total, and display "40 → 45" ahead of the edit. Employees and lines not included in the call stay as they were. The edit does not submit anything; submitting belongs to `run_payroll`, a tool this plugin never uses. The editing tool itself is `update_payroll`, called here with `hours: "45"`.